The Anthropic article "How to scale agentic coding across your engineering organization" names four common applications of agentic coding tools, meaning tools that understand broader context and handle multi-step tasks. They are legacy system modernization, faster onboarding, incident response assistance and broader technical participation. The article presents these four as starting points rather than an exhaustive list of what agentic coding can be applied to.